A rotation student has loaded single-cell counts for mature and newly transcribed RNA into an AnnData object. Before training anything, she wonders how to trim and scale the data and which settings to start from. The veloVI reference in the scvi-tools skill of Anthropic's bio-research plugin (knowledge-work-plugins repository) prepares data for RNA velocity analysis in two calls to scvelo, imported as `scv`.

```python
scv.pp.filter_and_normalize(
    adata,
    min_shared_counts=20,
    n_top_genes=2000
)

scv.pp.moments(adata, n_pcs=30, n_neighbors=30)
```

The first call filters and normalizes the data, with `min_shared_counts` set to 20 and `n_top_genes` set to 2000. The second call computes moments with `n_pcs=30` and `n_neighbors=30`. The reference notes that the moments are computed for comparison with scVelo, the traditional velocity method that it later runs beside veloVI. The student runs both calls in this order before setting up the veloVI model.